**Claude Models on Google Cloud (Anthropic managed): advisor tool access**

Claude Models on Google Cloud (Anthropic managed) offers the advisor tool in beta, and the Messages API is the only API listed for it there. With this tool, a faster, lower-cost executor model consults a higher-intelligence advisor model mid-generation. A request enables it by placing a tool of type `advisor_20260301` in `tools` and sending the `advisor-tool-2026-03-01` beta header. Managed Agents is listed for advisor support on the Claude API and on Claude Platform on AWS, but it is not listed for this Google Cloud platform.